**Did the directory sync add the new hires?**

Marcus manages identity for a logistics firm. Each Monday he compares a spreadsheet of joiners, movers and leavers against the Claude member list by eye, to see whether the company directory pushed its changes through.

The Compliance API activity feed gives him the events directly. For users managed through SCIM directory provisioning, `GET /v1/compliance/activities` records three activity types:

- `scim_user_created`: a SCIM user was provisioned.
- `scim_user_updated`: a SCIM user was updated.
- `scim_user_deleted`: a SCIM user was deleted.

All three carry a required `user_id` string, so Marcus can group one person's lifecycle events by that value. He filters with `activity_types[]`, which cannot be combined with `exclude_activity_types[]`:

```
GET /v1/compliance/activities?activity_types[]=scim_user_created&activity_types[]=scim_user_updated&activity_types[]=scim_user_deleted
```